An automation at a marketing firm grants employees a bigger Claude cap by writing the new number straight to their account. The caps go up, yet the employees' asks stay in the waiting queue.

The firm uses the Spend Limits API for Claude Enterprise organizations, and the script calls `POST /v1/organizations/spend_limits`, which sets a per-user spend limit. Setting a limit directly does not transition a pending spend limit increase request, the record created when a member clicks **Request more usage** in claude.ai. That is why the queue never drains.

To resolve a request, the script should call `POST /v1/organizations/spend_limit_increase_requests/{id}/approve`. Approving writes the same per-user spend limit row that the direct call writes, so it both sets the limit and resolves the request. As a `POST` endpoint, it needs an Enterprise Admin API key with the `write:spend_limits` scope.